A fund administrator faces a long list of ledger-versus-chain differences across many coins and wants to start with the ones worth the most money, then narrow down to a single chain.

The dashboard built by the tres-recon-gaps skill in the TRES Finance plugin for Claude Code is arranged for that order of work. Gaps are grouped by asset into collapsible sections, sorted by absolute net fiat gap in descending order, so the largest group comes first whether its gap is positive or negative. The toolbar above offers search, a direction filter and a platform filter.

Had the administrator asked for particular assets in the chat, the toolbar would also carry a visible badge such as `Filtered: ETH, USDC`, showing that an asset filter was applied.